**Simple tagging job on Claude Opus 5.6: how do I make it think less?**

*All I need is a one-word category per ticket. In the past I'd shrink the thinking budget or switch thinking off. What works now?*

Neither of those does. Claude Opus 5.6 always thinks, and the Claude API returns a 400 for a thinking budget and for `thinking: { type: "disabled" }`. Claude Sonnet 5.6 and Claude Opus 5.5 follow the same rule. On all three, thinking depth is controlled by `output_config.effort`: lower it for less thinking, raise it for more. In TypeScript:

```typescript
const response = await client.messages.create({
  model: "claude-opus-5-6",
  max_tokens: 16000,
  output_config: { effort: "low" },
  messages: [{ role: "user", content: "Billing or technical? 'I was charged twice.'" }],
});
```

The `thinking` field can stay out; sending `{ type: "adaptive" }` is equivalent.